Windows Subsystem for Linux (WSL) can be connected to Claude Science (beta) as your own compute. Run the **Add compute** command in the Ubuntu terminal and leave that terminal open. If the connection doesn't work this way, connect over SSH instead. For smaller jobs, the virtual machine on your PC is another option.